**Many busy sessions at once can halt a thread**

Activity in other sessions can contribute to stopping a workflow run's thread in Claude Managed Agents (beta), because the server totals what all of an organization's sessions do per minute. The halted thread's own stream carries a `session.error` whose message names a rate limit, and the client should hold its request for the agent to continue for one minute. A tool call that meets this per-minute limit is retried by the server instead when async tools are in use.